**Could one company end up holding all the Lead seats in MCP's Governance Working Group?**

A single organisation can supply at most 2 Leads. The charter of the Model Context Protocol (MCP) Governance Working Group calls this limit the org-diversity invariant, and it applies at two points. It is enforced when a Lead is selected, so an organisation that already has 2 Leads cannot gain a third. It is also maintained throughout each term, which means the limit keeps holding after the selection is over. The rule counts Leads per organisation, and it is a structural addition to the standard working group membership model that the group otherwise follows.